**`/usage-credits` in Claude Code**

`/usage-credits`, previously named `/extra-usage`, lets you configure usage credits, or request them from your admin, when you hit a limit in Claude Code. It opens your usage-credits billing settings in the browser. Team and Enterprise members without billing access instead send a usage-credits request to their admin from the CLI. At a terminal where no browser can open the page, for example over SSH, the command prints the URL, which requires Claude Code v2.1.205 or later.